**We save Terraform plans to a file for review before applying. Does that change how we should pass Claude API credentials?**

It's the reason to keep secrets out of the `provider "anthropic"` block. A key or token written there would be held in the saved plan. A clean block for the beta provider looks like this:

```hcl
provider "anthropic" {
  organization_id = var.organization_id
}
```

Supply the credential from outside the block. In a pipeline, choose a Workload Identity Federation profile with `ANTHROPIC_PROFILE`. At a terminal, sign in with `ant auth login` from the `ant` CLI. An API key comes last, for cases where neither of those works, and even then it stays out of the provider block.